**Building a dashboard on the Managed Agents event stream. When a session pauses at its budget, where do I get the cost figure?**

Take it from the `session.usage` event, which carries cumulative usage and list cost. In Claude Managed Agents (beta), a session reaching its budget emits events in this order:

1. `session.thread_status_idle` with `stop_reason` `budget_reached`, as each thread pauses.
2. `session.usage`.
3. `session.status_idle` with `stop_reason` `budget_reached`.

The usage event always comes immediately before that session idle event, so you have the totals by the time the session reports idle. If workflow runs are open, each run that isn't already idle also gets a `workflow_run.status_idle` event.